**Sampling settings on Claude Opus 4.1: any restriction?**

There is one. Claude Opus 4.1 launched on August 5, 2025 with the rule that you could specify `temperature` or `top_p`, but not both in the same request. Setting `temperature` alone was allowed, setting `top_p` (the nucleus sampling parameter) alone was allowed, and the pair together was not. Pick whichever of the two parameters you actually tune and leave the other out of Opus 4.1 requests.

Anthropic described the model itself as an incremental update to Claude Opus 4, with enhanced capabilities and performance improvements.